**Worked example: sizing and pricing a request to Claude Opus 5**

A developer plans to send a long report to Anthropic's Claude Opus 5 and to ask for a written analysis. The report comes to 200,000 tokens, the units in which a model's input and output are counted, and the developer budgets 20,000 output tokens.

**Fit.** Claude Opus 5 has a context window of 1M tokens, which is its default and also its maximum, so the 200,000-token report fits. The 20,000 output tokens are well under the model's ceiling of 128K.

**Price.** Opus 5 charges $5 per million input tokens and $25 per million output tokens.

- Input: 0.2 million × $5 = $1.00
- Output: 0.02 million × $25 = $0.50
- Total: $1.50

Claude Opus 4.8 has the same price, so identical token counts would produce an identical bill there.

**Effort.** The developer next picks an effort level, which is the main control on Opus 5. The choices are `low`, `medium`, `high`, `xhigh` and `max`, the full ladder.

**Results for the money.** Anthropic's changelog entry for Opus 5 carried a chart of reasoning pass rate. It showed Opus 5 above Claude Fable 5 and above Opus 4.8 at the same cost per task.

**Using a subscription.** Opus 5 is also part of Anthropic's plans. Anthropic announced it as the strongest model on Claude Pro and made it the new default model on Claude Max.